A desktop extension (a packaged local MCP server in Claude Desktop) can appear installed while its tools are unavailable. Restarting Claude Desktop refreshes the extension registry. After that, the user opens Settings > Extensions, clicks the extension, and checks that every required field is filled in and that API keys or authentication credentials were entered correctly. For configuration issues there is one more check: any file paths must point to existing directories that the user has access to.